Dmitri writes backend services in a JetBrains IDE. He wants Claude Code to stop asking about every file edit, and he has spent ten minutes hunting through the IDE for a dropdown like the one a coworker clicks in VS Code.

The control he needs is on the keyboard. The Claude Code JetBrains plugin runs Claude Code in the IDE terminal, so permission modes, which set what Claude may do without asking, switch exactly as they do in the CLI. Pressing `Shift+Tab` during a session cycles through the modes, and the status bar shows the active one, such as `⏵⏵ accept edits on`.

Dmitri can also choose the mode when launching by passing `--permission-mode`. This command starts a session in `plan`, which suits exploring a codebase before changing it:

```bash
claude --permission-mode plan
```